Monthly totals at a poetry-workshop app show twice as many discounted retries as the app ever sent. Replies are streamed, and a counter goes up each time an event mentions the discount's result.

The counter is reading `usage.fallback_credit`, the outcome object of fallback credit, a Claude API beta that removes the second caching charge when a refused request moves to another model. The object comes with the `fallback-credit-2026-07-01` beta. A stream delivers it in `message_start` and once more in the final `message_delta`, so the app should count it once per response. It describes that response alone and is no running total across retries. Two of its reasons, `reprice_unavailable` and `not_enabled`, mean that the request was served with no credit. They can show up in the `strict` redemption mode as well as in `best_effort`, and they leave the developer nothing to change.